`HTTPS_PROXY` names the corporate HTTP proxy that Claude Code sends its requests through, and requests to a gateway are included. One condition matters when that proxy applies to a Claude apps gateway that the organization hosts: sign-in needs either the proxy's hostname to resolve to private addresses or the gateway host to be listed in `NO_PROXY`.